Fewer read and write calls per connector starting December 14, 2026 need not mean that people are using connectors less. If an organization has Cowork sessions running in the cloud, the Claude Enterprise Analytics API counts some calls as unclassified from that date, which makes comparisons across it invalid. In connector usage, the shift shows up as lower `read_call_count` and `write_call_count`, with those calls going to `unclassified_call_count`.